The search result content block in the beta Claude Messages API has `type: "search_result"` and three further fields that are not optional: `content`, an array of text blocks; `source`, a string; and `title`, a string. Two optional fields can be added, a `citations` configuration (with an `enabled` boolean) and `cache_control`.

```json
{
  "type": "search_result",
  "source": "https://example.com/guide",
  "title": "Setup guide",
  "content": [{"type": "text", "text": "Install the package first."}]
}
```